A print shop only takes flyer orders of 100 copies or more. Its developer has Claude read customer messages into an order object, and plans to paste "at least 100" into the prompt, fearing the rule vanishes once the SDK simplifies the schema.

The rule isn't dropped silently. With structured outputs, Claude answers in JSON that follows a schema, and most Claude SDK helpers transform that schema when it uses unsupported features. For a `copies` field declared with `minimum: 100`, the schema sent to Claude has a plain integer, and the SDK adds `{minimum: 100}` to that field's description. Claude therefore receives a simplified schema in which the limit appears as descriptive text instead of as a constraint.

This rewriting doesn't happen in the Java SDK, which rejects unsupported constraints during local schema validation instead of transforming them.